# Comparison: memory stores on cloud and self-hosted environments

A memory store (beta) gives a Claude Managed Agents agent text documents that persist across sessions. The request that attaches one is identical for both environment types. What happens in the sandbox afterward is not.

## The shared part

Each `resources` entry carries `"type": "memory_store"` and a `memory_store_id` holding the `memstore_...` ID, with `access` and `instructions` as optional extras. This Python call fits either environment:

```python
session = client.beta.sessions.create(
    agent=agent.id,
    environment_id=environment.id,
    resources=[
        {
            "type": "memory_store",
            "memory_store_id": store.id,
            "access": "read_write",
        }
    ],
)
```

The location of the store's directory is reported in `mount_path` on the session's memory-store resource (`mountPath` in Java and PHP, `MountPath` in C# and Go). Code should take the path from that field and not assemble it.

## The differences

| Question | Cloud | Self-hosted |
|---|---|---|
| What is the directory? | A live mount | A local copy that the environment worker syncs |
| When does a write reach the store and other sessions? | Writes under the mount path are persisted and kept in sync | Only at a sync |
| Which resource types are accepted? | Not restricted to memory stores | `memory_store` only |

Once a write to a `read_write` store is saved, it is recorded as a memory version attributed to the session that made it.

## Platform exceptions

- On Claude Platform on AWS, self-hosted sessions can't attach memory stores.
- On Claude Models on Google Cloud (Anthropic managed), memory stores aren't supported for self-hosted sessions either.
- On Amazon Bedrock, the agent reaches a store through memory tools that the service runs, with no directory mounted in the sandbox.